**Removals get reverted, additions remain: federation rule drift in Terraform**

Drift on a federation rule is corrected in only one direction by the Anthropic Terraform provider. An extra workspace, enabled by someone outside Terraform, is left as it is, and an ordinary `terraform plan` says nothing has changed. A workspace that someone disabled outside Terraform shows up in the next plan and is restored by the next `terraform apply`, provided the configuration names that workspace in an `anthropic_federation_rule_workspace` resource.